"Prefers the north gate" appears four times in what a landscaping-crew dispatch agent remembers, and one entry still lists a client's old address. The developer also suspects that past conversations hold patterns nobody wrote down. The agent runs on Claude Managed Agents, Anthropic's managed agent harness (beta).

Dreams, released as a research preview on May 6, 2026, address all three problems. A dream took two inputs: an existing memory store and past session transcripts. Its output was a reorganized memory store in which duplicates were merged, stale entries were replaced, and new insights were surfaced. For the dispatch agent, the repeated gate note is a duplicate, the old address is a stale entry, and the transcripts are read together with the store.

To try it, the developer requests access at https://claude.com/form/claude-managed-agents and sends the `dreaming-2026-04-21` beta header, which gates the dream endpoints.